A pilot group that was given its own installation setting on an organization-owned plugin can be folded back in when the pilot ends. Once the group's setting is gone, each member receives either the organization-wide value or a setting from another of their groups. The Claude Enterprise Plugins API does this through `DELETE /v1/organizations/plugins/{plugin_id}/installation_settings/{target}` with the group's `rbac_group_` ID as `{target}` and the `write:plugins` scope. Expect `404` when the group has no setting of its own to drop.